Before a leave application or any other write action is filed in the Darwinbox HR platform from Claude, the user gets to see its details and is asked to confirm. The Claude marketplace listing for the Darwinbox plugin calls this pattern "review-then-submit" and says it governs the write actions offered by Darwinbox's MCP server.